Twenty-seven fonts share one license in Anthropic's anthropics/skills repository. Five have Mono in their names: DM Mono, Geist Mono, IBM Plex Mono, JetBrains Mono and Red Hat Mono. Four end in Sans: Instrument Sans, Pixelify Sans, Smooch Sans and Work Sans. The other eighteen are Arsenal SC, Big Shoulders, Boldonse, Bricolage Grotesque, Crimson Pro, Erica One, Gloock, Italiana, Jura, Libre Baskerville, Lora, National Park, Nothing You Could Do, Outfit, Poiret One, Silkscreen, Tektur and Young Serif. The repository's THIRD_PARTY_NOTICES.md file attributes all of them under the SIL Open Font License v1.1.